**The `input_required` task state: server rules in MCP SEP-2322**

`input_required` is the task status that a Model Context Protocol server uses to signal that a task needs more information. SEP-2322 (Multi Round-Trip Requests, Final, created 2026-02-03) sets two server rules for it in the persistent workflow, which is built on Tasks. A server MAY report this state in its reply to `tasks/get`. While the task is in that state, the server MUST include an `inputRequests` field in its `tasks/result` response. These are the rules as accepted; authoritative requirements are in the current specification.